Claude Haiku 5.5 (`claude-haiku-5-5`) users who move Messages API code to Claude Sonnet 5.6 meet three main behavior changes. Thinking can't be disabled on Claude Sonnet 5.6. Forced tool use, which is a tool choice of `any` or `tool`, returns errors. Edits to earlier turns of the conversation return errors as well. The price per token on Claude Sonnet 5.6 is higher than on Claude Haiku 5.5.